For a Kubernetes pod to be covered by the runner egress rule of Claude Code's self-hosted Agent Proxy, now in public beta, it must carry the label that the policy matches. It also sets `dnsPolicy` to `None` with `127.0.0.1` as its nameserver, maps the proxy's host name to the proxy's IP address through `hostAliases`, and sets `net.ipv4.ping_group_range` to `"1 0"`. That sysctl shares one pod-level `securityContext` with the non-root settings. All of this belongs in the self-hosted runner's pod template:

```yaml
metadata:
  labels:
    egress: agent-proxy
spec:
  dnsPolicy: None
  dnsConfig:
    nameservers: ["127.0.0.1"]
  hostAliases:
    - ip: <proxy-ip>
      hostnames: ["<proxy-host>"]
  securityContext:
    sysctls:
      - name: net.ipv4.ping_group_range
        value: "1 0"
```